Someone who wants to know how Netflix measures model performance and developer productivity, and how it drives continuous improvement, will find those evaluation frameworks among four subjects of one webinar on claude.com. The same session addresses moving the developer experience beyond operational assistant bots, the Claude Sonnet 4.5 features that Anthropic credits with reliability and performance, and the way Netflix prioritizes and scales internal AI capabilities across an organization of 3,000+ developers. Available on demand, it is titled "Scaling AI Agent Development at Netflix: Production Insights with Claude Sonnet 4.5".